`CLAUDE_CODE_MAX_CONCURRENT_SUBAGENTS` sets how many subagents, the helper agents that Claude delegates work to, can run at once in a Claude Code session. It overrides the default limit, which Claude Code 2.1.349 changed on December 16, 2026. That release raised the default from 20 to 64. With 4 GB of memory or less, the new default was 32 instead.